**Q: I'm about to embed Zoom meetings in a React Native app with Claude's help. Does the Zoom plugin warn about places where Zoom's own docs and code disagree?**

It does. The partner-built Zoom plugin in the anthropics/knowledge-work-plugins GitHub repository has a Meeting SDK skill, and its React Native troubleshooting folder holds a file titled "Deprecated and Contradictions Notes". The path is `partner-built/zoom-plugin/skills/meeting-sdk/react-native/troubleshooting/deprecated-and-contradictions.md`.

The file lists six inconsistencies observed from analyzed package and source artifacts of Zoom's React Native Meeting SDK wrapper. They concern reference URL naming, Meeting SDK versus Video SDK wording, a mismatch between the example UI and the API shape, Android bridge fragility, event model limitations, and version and toolchain caveats in the demo docs.